**Do I need both the `www` and non-`www` versions?**

*Habit from other tools: I always list `example.com` and `www.example.com`. Necessary for Claude Managed Agents web filters?*

One entry is enough, as long as it is the bare one. In `allowed_domains` and `blocked_domains` for `web_search` and `web_fetch`, an entry covers itself and all of its subdomains, and `www.` is treated as an ordinary subdomain. This blocks both hosts:

```json
{
  "type": "web_fetch",
  "name": "web_fetch",
  "enabled": true,
  "blocked_domains": ["example.com"]
}
```

Coverage only runs downward. An entry of `docs.example.com` does not cover its parent `example.com` or a sibling such as `api.example.com`. For the same reason, listing `www.example.com` alone would leave the bare domain out.